Anthropic pairs a stored credential with an MCP (Model Context Protocol) server in Claude Managed Agents by comparing URLs, since a vault credential is tied to a single server URL. For that pairing to happen, the session has to be told which vaults to use, and this is done when the session is created, alongside the agent and the environment:

```json
{
  "agent": "agent_abc123",
  "environment_id": "env_abc123",
  "vault_ids": ["vlt_abc123"]
}
```

The array that carries the vault identifiers is `vault_ids`.